**Worked example: closing the loop on CI test failure rate**

"Closing the loop" is a Stage 6: Maintenance play in Anthropic's AI-native SDLC playbook (August 21, 2026). A deterministic script watches one metric and invokes Claude when a control band around its baseline is breached.

**Detection.** The service owner or platform engineer picks a metric with a stable rolling baseline. This example uses CI test failure rate; post-deploy 5xx rate and PR cycle time are the playbook's other examples. The script typically computes mean and standard deviation (σ) over a rolling window and applies Western Electric or similar rules, so slow drift is caught as well as spikes. It is version controlled and unit tested, and no model takes part in detection.

**Response tiers.** These live in version-controlled config, here bands.yaml:

```yaml
metric: ci_test_failure_rate
baseline: rolling_30d
rules: western_electric
tiers:
  1sigma: { action: log }
  2sigma: { action: diagnose,
            tools: "Read,Grep,Bash(gh run view *)" }
  3sigma: { action: propose,
            routes: [pull_request, runbook:rollback-deploy] }
```

A 1σ breach is only logged. At 2σ the script invokes Claude read-only to diagnose. At 3σ Claude may act, but only by opening a PR into the review gate or triggering a pre-approved runbook.

**Rollback.** Since this play calls the rollback on a breach, the path has to be proven in advance. The playbook wants it to be the most rehearsed path in the pipeline: one command the agent can run, exercised regularly in staging.

**Diagnosis and triage.** The agent writes intent.md in the Stage 1: Plan format, covering the anomaly and its evidence, a proposed outcome, the affected systems and any open questions. The service owner or on-call engineer chooses fix now, schedule or dismiss, and sends product-facing findings to the product owner. Dismissals tune the bands and help reduce noise. Once a fix ships, the team adds an eval for the incident to guard against a repeat.